When `./start.sh` in the NVIDIA OpenShell quickstart for Claude Managed Agents stops with `set ANTHROPIC_ENVIRONMENT_KEY in .env and uncomment the line`, the environment key's line in `.env` is empty or still commented out. The problem can be caught beforehand without exposing the secret, by counting matching lines instead of reading the file. A count of `0` predicts that error, and `1` shows that the key is in place. The command that produces the count is:

```sh
grep -c '^ANTHROPIC_ENVIRONMENT_KEY=.' .env
```